The `instrument-data-to-allotrope` skill, which standardizes lab instrument files, needs a settings check before it is uploaded for an organization in Claude.ai. On a Team or Enterprise plan, the Organization Owner opens Organization settings, searches for "Skills" and clicks the first result. There the owner makes sure that both switches are turned on: the one for skills and the one for code execution.